**I've been burned by automation that runs off in the wrong direction and I only find out at the end. If I hand Claude Tag a large job, do I get any say before it's finished?**

You get a say at the start and along the way. On a bigger task, Claude Tag shows you its plan first, so you can adjust the approach up front. Once work is underway, you can still redirect it, and since Claude shows its progress while working in the background, you can see where it's headed.

This isn't limited to whoever made the request. You or anyone on the team can shape how Claude works just by asking.